**The `stop_sequences` parameter**

`stop_sequences` is an optional array of strings in the beta Messages API. Each string is a custom text sequence that causes the model to stop generating. When one is encountered, the response's `stop_reason` is `"stop_sequence"` and its `stop_sequence` field contains the string that matched. A turn that the model completes naturally has a `stop_reason` of `"end_turn"`.

```json
"stop_sequences": ["END", "###"]
```